# Troubleshooting Recurring Friction in Claude Code

Some annoyances in Claude Code are signs of a missing extension. Each entry pairs a symptom with the feature that addresses it.

**Symptom: Claude opens file after file to locate where a symbol is defined or used.**
Install a code intelligence plugin for your language. Code intelligence connects Claude to a language server, which provides symbol-level navigation and diagnostics such as live type errors. Claude can then jump straight to a definition without reading the whole file. It is meant for typed languages and for large codebases where grep is slow or imprecise.

**Symptom: You act as a courier between Claude and a browser tab it can't see.**
Connect that system as an MCP server. MCP gives Claude access to external services and tools, for data and for actions alike. Querying a database, posting to Slack, and controlling a browser are examples.

**Symptom: A side task buries the conversation in output you won't reference again.**
Send the task to a subagent, an isolated execution context that runs its own loop and returns only a summary. A research task can read many files there and report just its key findings. The same feature serves parallel tasks and specialized workers.

**Symptom: You repeat "be shorter," "explain more," or "use the same format."**
Set an output style, which supplies instructions for Claude's role, tone, and response format in every response of a session. The built-in Concise style shortens responses, and a custom style can, for instance, lead each answer with a diagram. An output style is also the right tool when Claude should act as something other than a software engineer.